In the `employment-legal` plugin from anthropics/claude-for-legal, the `cold-start-interview` skill follows a set order. Part 0, covering the user's role and integrations, comes first. Footprint questions follow, on states and countries, hiring and termination review triggers, and severance practice. The skill then reads the seed documents, which are the handbook and three termination memos, builds the jurisdiction-specific escalation table, and finally writes the plugin's configuration file.